**Four Failure Modes and Their Remedies in Matt Pocock's Skills**

The Claude marketplace listing for the Matt Pocock's Skills plugin says that its skills address four core failure modes of working with AI agents. Each is paired with its own remedy.

| Failure mode | Remedy given in the listing |
|---|---|
| Misalignment | Grilling, used to clarify intent before building |
| Verbosity | Domain language, built via CONTEXT.md and ADRs |
| Non-functional code | TDD and structured debugging loops |
| Architectural decay | Specs, architecture review and codebase design skills |

Three terms in the table need definitions. Grilling is the plugin's name for a session that stress-tests a person's thinking before code is written. TDD stands for test-driven development. ADRs are architecture decision records.

The remedies act on different things. The answer to misalignment concerns intent and comes before building starts. The answer to verbosity concerns language and involves written project material, the CONTEXT.md file and ADRs. Non-functional code is met with testing and debugging, while architectural decay draws on specs, review and design.

Two of the plugin's commands deal with subjects that appear in the table. `/domain-modeling` refines project terminology, and `/improve-codebase-architecture` is for architecture optimization. A further command, `/wayfinder`, deals with scale: it plans large work that spans multiple sessions.